**I pasted in the "Communicating clearly" text, but Claude Fable 5.2's reports still omit the test results I care about. Did I do it wrong?**

Probably not. That system prompt text is a starting point meant to be adjusted to your readers and your product. Depending on the use case, you may need to add instructions about length or name specific details to include, such as your test results.

The effects Anthropic observed concern readability. In its testing on agentic tasks, Claude Fable 5.2's final reports became less dense and contained fewer semicolons. On workflow automation tasks, sentences also got shorter. The text tells the model to leave out unnecessary details unless the reader asks, so state plainly which details your readers need.